**After resuming on a Ruby SDK thread I only got the tail end of the answer. Where did the first part go?**

It is in `thread.messages`. With message threads, the beta feature of the Anthropic Ruby SDK that keeps a conversation on the server, a call that resumes an earlier call's reply returns only the rest of the turn. The content produced before the stop is not repeated in the return value.

This matters for tool use in particular. Any tool calls from the earlier part of the turn that still need an answer are also in `thread.messages`, so code that reads only the resuming call's result will miss them.